**Our vendor is registering an EFS bucket on our behalf. Who does what, and where do I click "Test setup"?**

You don't click it; the company registering the bucket does. For an Enterprise Frontier Safeguards (EFS) bucket that a company registers for one of its customers, the handoff runs in this order:

1. Before deploying the CloudFormation stack, you send the company your AWS account ID, the bucket's name and the AWS region.
2. You deploy the stack in your AWS account.
3. You tell the company that the deploy has finished.
4. The company presses "Test setup" in the Claude Console.

Wherever the template's comments mention the Console or direct you to Anthropic, go to that company instead.